# Incident report: injected text survived into a compaction block

**Summary.** A long-running research agent on the Claude API opened a document through a tool at turn 12. The document contained instructions aimed at the agent. The problem was noticed at turn 60, after a compaction block, which stands in for older turns, had absorbed the text.

**First response, judged insufficient.** The on-call engineer edited the stored history and set `prefix_mismatch_behavior: "drop_block"`, the mode in which `thinking` blocks that fail the prefix check are dropped and the request succeeds. Requests worked again, but the blocks were still in storage. Each could restate the injected instructions, and their contents can be neither inspected nor edited.

**Correct cleanup.**

1. Wherever the offending `tool_result` was still in the stored history, the block stayed, since its `tool_use` requires a result. Its content became a short note saying the output had been removed.
2. The compaction block was deleted whole. The conversation resumed from a summary the team wrote, free of the injected text.
3. Every `thinking` and `redacted_thinking` block after turn 12, the first place the text appeared, was deleted. Text found in `system` or `tools` would have meant deleting all of them.
4. The team reviewed the tool calls made after turn 12 and reversed those that needed reversing.

**Applies also to.** Steps 2 and 3 are the same when a compaction block holds a secret or personal data that must be deleted.